**What is the "on-call Bundle" in Claude Tag, and what can my script do with it?**

It's the Bundle that claude.ai attaches as part of an on-call setup. With the Claude Tag API (beta, Claude Enterprise organizations only), your script can list it and read it. It can't change the Bundle's contents, which are its instructions, repositories, plugins, credentials, and domain entries: such a request returns `400` with `bundle_on_call`. When that code appears, the script has tried to modify the on-call Bundle, so skip it in bulk edits. Content changes happen in claude.ai, where organization owners and Claude Tag admins edit Bundles and on-call members can make limited changes to some of them.